**Q: Getting speed out of AI is basically the engineering department's job, right? Does DoorDash see it that way?**

No. DoorDash co-founder Andy Fang argued the opposite in an Office Hours conversation with Boris Cherny: if a company wants to really take advantage of AI velocity, "it's not just an engineering problem, it's a whole company problem." In his view, cross-functional leaders have to be brought in to change the way they work in order to unlock that speed, and DoorDash had to build alignment with them. Product review was his example. Fang said people need to be okay with it not necessarily working the same way, and he asked, "Or do we even need to have product review?"